Why would the first page of a stock report be the last one written? A finance student asked this after watching a mentor leave the opening page blank until everything else was finished.

The same order is built into the initiating-coverage skill from the equity-research plugin in Anthropic's financial-services repository. Its Task 5 workflow, which assembles the final report, tells Claude to write the Investment Summary last, after the full analysis is complete. The summary is the Page 1 content and has to be a complete synthesis of all findings, so those findings must exist first.

The format is specific: 500-700 words, with 3-4 detailed bullets under bold headers. Among the four synthesis pieces in Step 4, it follows the Investment Thesis, the Risk Assessment, and the Price Target & Recommendation.